**A Claude Sonnet 5.5 request rejected for its sampling settings**

Code that customizes sampling values will have its Messages API requests refused by Claude Sonnet 5.5. Running without thinking does not get around the refusal, since the rule holds whether or not the model uses extended thinking. The fix is to leave those values at their defaults. Three parameters are affected: `temperature`, `top_p` and `top_k`.